A product designer's agent now keeps notes between conversations, but she wants it to record links and follow-ups and to arrange them differently. She wonders where to tell it so.

The place is the optional `prompt` field of the memory store resource attached to a Claude Managed Agents session. That text is injected into the system prompt and steers how the agent uses the store: when to read, what to write and how to organize it. Anthropic's "Agents that remember" workshop calls it "the lever you'll iterate on." Its example reads:

```json
"prompt":"Track which CwC sessions I have attended, resource links I mention, and anything I flag to follow up on."
```

The workshop suggests an experiment: change the `prompt` in the `MEM_RESOURCE` variable that holds the resource JSON, rerun the step that creates the sessions with memory attached, and check whether the file structure in the store changes.